"No active Ralph loop found." is the message Claude is told to give when a user asks to cancel a Ralph loop (a repeating same-prompt loop in Claude Code) and the loop's file is absent. The message depends on a first step, a Bash test whose result must be NOT_FOUND:

```bash
test -f .claude/ralph-loop.local.md && echo "EXISTS" || echo "NOT_FOUND"
```

Both the test and the wording come from the Ralph Loop plugin's cancel-ralph command.